A calendar reminder to "resubmit every Monday" is how the developer of a bicycle maker's internal warranty-claim sorter plans to deal with a rejection from Anthropic. His company's Enterprise Frontier Safeguards (EFS, in beta) application shows **Not eligible yet** in the Verification Portal, Anthropic's site for applying to programs. The status appears when Anthropic didn't approve the application, and also when an earlier approval ended.

The page itself decides his next move, so the weekly reminder can go. If it says when the company can apply again, he waits until that time has come and then clicks **Apply again**. If it names no time for another attempt, the right button is **Contact support**. He reads the page, finds that it gives a time, and replaces the recurring reminder with a single one for that point.